**Claude Code on Windows, versions 2.1.118 to 2.1.120: a timeline**

Three consecutive releases of Claude Code, Anthropic's agentic coding tool for the terminal, changed how it works on Windows machines.

**2.1.118: WSL can follow Windows policy.** This release introduced the policy key `wslInheritsWindowsSettings`. With it, Claude Code running under WSL on Windows can inherit the managed settings defined on the Windows side.

**2.1.119: PowerShell catches up with Bash on permissions.** Commands issued through the PowerShell tool became eligible for auto-approval in permission mode, which brought them in line with the behavior of Bash commands. The same release made a change that was not specific to Windows: choices made in `/config`, such as theme, editor mode and verbose, began to persist to `~/.claude/settings.json`. They also started to take part in the override precedence among project, local and policy settings.

**2.1.120: Git Bash becomes optional.** Git for Windows, the package that supplies Git Bash, stopped being a requirement. The fallback has a condition attached: when Git Bash is absent, Claude Code uses PowerShell as its shell tool.

The two PowerShell changes bear on each other. On a Windows machine without Git for Windows, version 2.1.120 runs shell commands through PowerShell, and the release before it had already allowed PowerShell tool commands to be auto-approved the way Bash commands are.